To display a screen that someone else is sharing, a web app on the Zoom Video SDK can either draw it on a canvas or insert a VideoPlayer element. The Zoom plugin in Anthropic's knowledge-work-plugins repository documents both routes. Drawing on a canvas uses `startShareView`, which the plugin labels legacy. Inserting an element uses `attachShareView`, which it recommends for SDK 2.2.10 and later. Either call is made when the `active-share-change` event reports the state `'Active'`.

```javascript
client.on('active-share-change', async (payload) => {
  const { state, userId } = payload;
  if (state === 'Active') {
    const element = await stream.attachShareView(userId);
    document.getElementById('share-container').appendChild(element);
  }
});
```